**I'm writing my first custom policy for a SigV4-signed service on Claude Platform on AWS. What goes in the Allow statements for ordinary real-time inference?**

Split the grants by resource type. Five actions go on workspace ARNs, and `ListWorkspaces` plus the two AWS STS actions go on `"*"`:

```json
[
  {
    "Effect": "Allow",
    "Action": [
      "aws-external-anthropic:CreateInference",
      "aws-external-anthropic:CountTokens",
      "aws-external-anthropic:GetModel",
      "aws-external-anthropic:ListModels",
      "aws-external-anthropic:GetWorkspace"
    ],
    "Resource": "arn:aws:aws-external-anthropic:*:*:workspace/*"
  },
  {
    "Effect": "Allow",
    "Action": [
      "aws-external-anthropic:ListWorkspaces",
      "sts:TagGetWebIdentityToken",
      "sts:GetWebIdentityToken"
    ],
    "Resource": "*"
  }
]
```

You can move `sts:GetWebIdentityToken` into its own statement and restrict it with conditions on `aws:CalledViaLast` and `sts:IdentityTokenAudience`. These statements assume SigV4. A principal that uses an API key also needs `aws-external-anthropic:CallWithBearerToken` on `"*"`.